An informative approval question states the action, the location and the exact input. If the tab lacks a URL, the phrase "a tab with no URL" fills the location. In Anthropic's TypeScript SDK, a `confirm` function for the browser toolset (beta) can assemble it as follows:

```typescript
const name = ctx.member;
const detail = shown(ctx.input);
const page = ctx.tabURL;
const where = page ? shown(page) : "a tab with no URL";
const question = `Allow ${name} on ${where}?\n${detail}`;
```

`shown` is your helper that escapes characters outside printable ASCII. The finished text goes to `askUser()`, which the developer supplies.